**Older thinking code on a different model**

After a developer points existing code at another Claude model, a request that sets `budget_tokens` may be rejected because the new model has no extended thinking. The way forward is migration to adaptive thinking and effort, which are the settings that the error names. The Claude API reports the problem as a 400 `invalid_request_error` reading `"thinking.type.enabled" is not supported for this model. Use "thinking.type.adaptive" and "output_config.effort" to control thinking behavior.`